Nadia is in-house counsel at a software firm, and a dozen inbound agreements landed this week. Her team keeps a playbook, its guide for reviewing such agreements, and she needs to know where each agreement strays from it before she reads closely.

Anthropic presents Claude Cowork, its product for handing tasks to Claude, for this kind of first-pass contract review. Nadia points Claude at the folder of inbound agreements and at the playbook. She comes back to one memo per contract. Each departure from the playbook that Claude identifies is cited to the clause where it appears. Where the playbook has gaps and doesn't cover something, those gaps are marked for her review. The result is a first pass, which Nadia then reviews herself.